**`MCP_TIMEOUT` and slow first responses in Claude Code**

`MCP_TIMEOUT`, when set above `60000`, gives an HTTP, SSE, or claude.ai connector Model Context Protocol (MCP) server more time to start responding to each request from Claude Code. The default allowance is 60 seconds, and the variable is in milliseconds. This command raises it to two minutes:

```bash
MCP_TIMEOUT=120000 claude
```

Setting the server's own `timeout` field above `60000` has the same effect for that server.